**Q: Claude on surveillance alerts: what does it do, and who decides?**

Claude prepares the case and the compliance officer decides it, according to Anthropic's guide "The AI investment firm". An investment firm's surveillance systems flag trades and messages that might break a rule. For each flagged item, Claude does three things. It reads the trade or message, it rates how likely the item is to be a real problem, and it drafts a recommendation to close or escalate the alert, with the reasons why. The compliance officer makes the call from that write-up, so the decision to close or escalate stays with a person.